An app that shows Claude's reasoning to users is affected by a silent default when it moves to Claude Opus 4.7 or Claude Opus 4.8: thinking summarization has to be opted into again. Setting `thinking.display: "summarized"` is the opt-in, and it is added in the case where reasoning is displayed to users. The edit is made by `/claude-api migrate`, the model migration subcommand of the `claude-api` skill.